How a stream is consumed decides whether its Anthropic SDK span records what the model answered. Even in content mode, the OpenTelemetry tracing setting that puts prompts and responses into spans, only certain methods capture a streamed response. Rust code needs `create_stream(params).accumulate()`, PHP code needs `messages->createStream()`, C# code needs `Messages.CreateStreaming()`, Java code needs `messages().createStreaming()`, and Go code needs `Messages.NewStreaming()`. Each of these is its language's counterpart of one method, `messages.stream()`.